**Q: Weingarten or Garrity flag fires at intake in the employment-legal investigation skill. What next?**

Research comes first and interviews wait. In the internal-investigation skill from Anthropic's claude-for-legal repository, the Weingarten flag fires when the respondent, complainant or an anticipated witness has union representation or collective bargaining coverage. The Garrity flag fires when the company is a public employer or acts under color of state law. If either fires, Claude is told to research the applicable rules, cite primary sources and verify that they are current. For Weingarten, the rules are the NLRA and state public-sector labor statutes. For Garrity, they are the 5th Amendment and the Garrity line of cases, plus any state analogs. The skill's instruction on timing reads: "Do not interview until the protocol is adjusted."